Each time the onboarding script runs, Omar posts a note for his manager saying who joined the finance group and when. He has been stamping it with his laptop's clock and looking up addresses in a spreadsheet.

Both values already arrive in the response. The Claude API's Add RBAC Group Member endpoint, which adds a User to an RBAC Group, returns an `RBACGroupMember` object. Its `created_at` field is an RFC 3339 timestamp in date-time format marking when the User was added to the RBAC Group, and its `email` field is the email of the User:

```json
"created_at": "2024-10-30T23:58:27.427722Z",
"email": "user@example.com"
```

Omar can copy those two fields into his note. The RBAC Groups API is for Claude Enterprise organizations only, and it cannot change membership of identity-provider groups (source type `"scim"`).